**Q: We already have a TypeScript codebase. Am I right that the Convex connector for Claude covers adding Convex to it, including auth, and isn't only for fresh apps?**

Yes. The Convex connector in the Claude marketplace includes a tool for exactly this case, `add_convex_to_existing_project`. It returns installation instructions, client wiring specific to your framework, and authentication guidance. New apps have their own tool, `start_convex_app`, which returns a scaffold command, template recommendations and setup steps instead. Keep in mind that `add_convex_to_existing_project` does not edit your codebase. Like the connector's other tools, it returns instructions and reference material and does not modify projects, so the installation and wiring changes are made separately.